Rotation of a customer-managed encryption key (CMEK) used with Claude puts new key material within the same key. You perform it in your key management service (KMS), on a schedule that you choose. Claude requires no action from you when it happens, and there is nothing to undo afterward. One precaution applies: keep the earlier key versions enabled.